# Briefing: planning an MCP app with the `build-mcp-app` skill

**Subject.** An MCP app is an MCP server that also serves widgets, interactive components shown in an iframe in the chat. The `build-mcp-app` skill, in the `mcp-server-dev` plugin of anthropics/claude-plugins-official, gives design advice and a minimal picker scaffold.

**Scope of a widget.** The skill recommends small widgets with a single purpose, such as a picker that picks or a chart that displays. A whole sub-app should be divided among multiple tools with focused widgets, rather than built inside one iframe.

**Limits to plan around.** The host page's DOM, cookies and storage are all out of a widget's reach. Remote images cannot be loaded reliably, so the server should inline them as `data:` URLs.

**What the scaffold contains.** There are two files. `src/server.ts` is the server; it uses `registerAppTool` for the tool and `registerAppResource` for the HTML resource under a `ui://` URI. `widgets/picker.html` is the widget. Four packages are installed:

```bash
npm install @modelcontextprotocol/sdk @modelcontextprotocol/ext-apps zod express
```

**Transport over HTTP.** Express handles `POST /mcp`. Each incoming request gets its own `new StreamableHTTPServerTransport({ sessionIdGenerator: undefined })`, which is closed on the response's `close` event. The route calls `server.connect(transport)` on the MCP server object and then `transport.handleRequest(req, res, req.body)`. The listening port is `process.env.PORT ?? 3000`.

**Transport for a local-only app.** A widget app that reads local files or drives a desktop application swaps the transport to `StdioServerTransport`. Packaging is then done with `build-mcpb`, the plugin's skill for bundling a local stdio server with its runtime.